**Q: My Zoom app uses user OAuth, and when I look someone up by email I get a 404 saying "User does not exist." The account is definitely real. What's going on?**

That is Zoom error code 1001. The REST API common-errors reference in the partner-built Zoom plugin for Claude, kept in Anthropic's knowledge-work-plugins repository, gives its cause as passing a `userId` in a User OAuth app. Such an app should use the `me` keyword in that position, sent with the user's Bearer token:

```javascript
// WRONG (User OAuth app)
fetch('https://api.zoom.us/v2/users/user@example.com', {
  headers: { 'Authorization': `Bearer ${userToken}` }
});

// CORRECT (User OAuth app)
fetch('https://api.zoom.us/v2/users/me', {
  headers: { 'Authorization': `Bearer ${userToken}` }
});
```

Replace the email address after `/v2/users/` with `me` and keep the same `Authorization` header.